Retrieve a Memory Store, a beta endpoint of the Claude API, can be called with curl against `api.anthropic.com`. The request returns a Claude Managed Agents memory store, a named container for agent memories. `$MEMORY_STORE_ID` holds the `memstore_...` ID, and `$ANTHROPIC_API_KEY` is sent as a bearer token in the `Authorization` header.

```bash
curl https://api.anthropic.com/v1/memory_stores/$MEMORY_STORE_ID \
    -H 'anthropic-version: 2026-10-21' \
    -H 'anthropic-beta: agent-memory-2026-07-22' \
    -H "Authorization: Bearer $ANTHROPIC_API_KEY"
```